A one-word report such as `"failed"` leaves Claude guessing about the cause of a tool failure and about its next move. When your code returns an error for a client tool through the Claude API, write the text so that it answers both questions: what broke, and what to try now. A tool that hit a rate limit could return `"Rate limit exceeded. Retry after 60 seconds."` That kind of instructive error message goes in the `content` of the `tool_result` block that has `is_error` set to `true`.